**Q: I came across the name Adalat AI in a list of Claude customers. Who are they, and what do they actually do?**

Adalat AI is a legal-tech nonprofit located in India. It builds justice technology for courts across India and the Global South. For judges and court staff, it provides real-time multilingual speech-to-text and AI-powered translation, and those two services run on Adalat's own models. Utkarsh Saxena is co-founder and CEO, and Arghya Bhattacharya is co-founder and CTO. Anthropic's case study covers the organization because it used Claude to accelerate its engineering capacity and to launch a national case information helpline on WhatsApp, where families can learn about their own court cases in their own language.